# Design note: deploying Claude Code where home directories are on NFS

**Context.** A team has several Linux machines that mount the same NFS home directories, and people run Claude Code on any of them.

**Goal.** Every session's executable must stay readable until that session ends.

**Decision 1: put the binary on local disk.** Each machine gets Claude Code on its own filesystem, installed with a Linux package manager or the team's deployment tooling. Two common defaults end up on the share, because both sit inside the home directory: a per-user npm prefix, and `~/.local/share/claude/versions/`, which the native installer uses.

**Decision 2: give each version on shared storage its own directory.** Running `npm install -g` over an existing npm installation deletes the earlier binary. On storage that several machines mount, that is the very file sessions on other machines are still executing. A new release is therefore installed alongside the existing ones, and users are moved to it afterward.

**Decision 3: retire versions conservatively.** An old version is removed only once no machine can still be running it. Looking for running processes before deleting does not settle the question, because one machine has no view of processes on the others.

**Decision 4: disable Claude Code's own updates.** The team sets `DISABLE_UPDATES` and rolls out releases itself. Without it, an npm installation that auto-updates on one machine performs the same in-place upgrade and pulls the binary away from sessions elsewhere.

**Rejected alternative.** Setting only `DISABLE_AUTOUPDATER` was ruled out, as users could still trigger a change with `claude update` or `claude install`.